**A plain chat, no tools: keep the reasoning or not?**

A screenwriting companion talks through plot problems with writers over long sessions on `claude-sonnet-5-5`. It calls no tools. The developer stores only the visible replies and resends those with each new message to the Claude API, and wonders whether dropping the rest breaks a rule.

No rule is broken, though keeping more is advised. The dropped pieces are thinking blocks, which come from the work Claude does before it answers. Sending them back is required only during a tool loop. In other turns it is recommended, because the models that keep earlier thinking blocks use that reasoning. Which earlier blocks are kept depends on the model. Saving the blocks with each reply and including them in later requests follows the recommendation, and it becomes mandatory inside the loop if the companion ever gains tools.